**Does the MCP Inspector CLI have a way to save a result to disk, or is shell redirection the only option?**

There is a flag for it: `--output <path>` sends the result to a file in place of stdout. What lands in the file is controlled by `--output-format`, whose default is `json`. That format writes the whole result, pretty-printed, so this is enough:

```bash
mcp-inspector --cli <server> --method tools/list --output tools.json
```

Fill in `<server>` with your server command, URL or config selection. The alternative format, `raw`, writes content instead of the full result, and only `tools/call` and `resources/read` support it.